**`ANTHROPIC_VERTEX_BASE_URL` and its companion variables**

`ANTHROPIC_VERTEX_BASE_URL` points Claude Code at an LLM gateway, an organization-run proxy, that fronts Google Cloud's Agent Platform. It replaces `ANTHROPIC_BASE_URL` and applies only if the gateway team named that provider. Four more variables complete the block. Replace the project ID and region with your own values, since Claude Code includes both in the path of each request to the gateway.

```bash
export ANTHROPIC_VERTEX_BASE_URL=https://llm-gateway.example.com/vertex
export ANTHROPIC_VERTEX_PROJECT_ID=your-gcp-project-id
export CLAUDE_CODE_SKIP_VERTEX_AUTH=1
export CLAUDE_CODE_USE_VERTEX=1
export CLOUD_ML_REGION=us-east5
```